**I'm starting a Zoom Team Chat integration with the Claude Zoom plugin. Is there just one chat API to learn?**

No, there are two. The Zoom Plugin, a partner-built Claude plugin at `partner-built/zoom-plugin` in Anthropic's knowledge-work-plugins GitHub repository, has a team-chat skill that includes an API Selection Guide. That guide explains that Zoom Team Chat offers two distinct APIs for different use cases: the Team Chat API, which sends messages as an authenticated user, and the Chatbot API, which sends messages as a bot. It tells you to choose between them before you start building, and it calls picking the integration type the critical first decision to make before writing any code.